**Support thread: "I cleared the list and still get events"**

*Topic: organization webhooks (beta) on the Claude API, called over plain HTTP with an Admin API key.*

**Question.** We no longer want deliveries at one of our organization webhook endpoints. I sent the request below, but events keep arriving.

```http
POST /v1/organizations/webhooks/wep_011CZkZDf8HnUq2mTxRbVn4s
anthropic-beta: webhooks-2026-10-07

{"enabled_events": []}
```

**Answer.** Your path and header are right. A `POST` to `/v1/organizations/webhooks/{webhook_endpoint_id}` is an update, and it can change `url`, `name`, `description`, `enabled_events`, or `state`. The same method on `/v1/organizations/webhooks`, with no ID, would create a new endpoint. The `anthropic-beta: webhooks-2026-10-07` header is needed on every request that manages endpoints, and you have to add it yourself here because only the SDK and the CLI send it for you.

The body is the problem. `enabled_events` names the event types that the endpoint receives, but an empty list doesn't clear it. The endpoint holds on to the types it already had.

Two requests do stop deliveries. The first keeps the endpoint and switches it off:

```http
POST /v1/organizations/webhooks/wep_011CZkZDf8HnUq2mTxRbVn4s
anthropic-beta: webhooks-2026-10-07

{"state": "disabled"}
```

The second removes it:

```http
DELETE /v1/organizations/webhooks/wep_011CZkZDf8HnUq2mTxRbVn4s
anthropic-beta: webhooks-2026-10-07
```

After disabling, a `GET` on the same path reads the endpoint, so you can confirm its `state`. A disabled endpoint still counts toward the organization's limit of 32 endpoints.